`user.interrupt`, `user.tool_confirmation`, `user.tool_result` and `user.custom_tool_result` make up the settle events of Claude Managed Agents. What they share is that they resolve work already in progress and do not start new work. A session accepts them even in its two restricted conditions: waiting on the client, shown as `stop_reason: requires_action`, and paused at its budget, shown as `budget_reached`.